`ending_at` becomes required in two cases when a Usage and Cost Analytics API request groups by project or project tag: the request sets `time_bucket_width`, or it groups by another dimension such as `model`. The parameter gives the end of the range and is spelled `endingAt` in Java and PHP and `EndingAt` in C# and Go. `cost_type` and `token_type` don't count as another dimension. Project and project tag reporting is in beta, header `analytics-usage-cost-2026-08-24`.